**Q: A colleague told me the Solve Intelligence plugin for Claude has several separate tools for law and standards material, not just one search. Did she get that right?**

She did. Of the nine tools that the Solve Intelligence plugin lists in the Claude marketplace, four are named for patent law and standards: `list_patent_law_and_standards`, `read_patent_law_and_standard`, `search_patent_law_and_standards` and `grep_patent_law_and_standards`. They differ in their leading verb, which is list, read, search or grep. Watch the spelling when you refer to them, because the read tool ends in the singular `standard`, while the other three end in the plural `standards`.